After a refused update that dropped two repositories from a Claude Tag Bundle and introduced a new one, both old repositories are still in the Bundle. The Claude Tag API, a beta for Claude Enterprise organizations only, behaves this way for an organization with restricted changes, one that can't add items to Bundles. A repository or plugin replacement containing additions alongside removals is rejected as a single unit, so the removals are lost with it.